# Decision guide: what a change to anthropic-sdk-python obliges you to do

The contributor guide CLAUDE.md in the Anthropic SDK for Python repository (anthropics/anthropic-sdk-python) attaches duties to certain kinds of change. Ask these questions before you open a pull request.

**Can a user see the change?**
If so, it gets a changelog note. The answer is the same when the change fixes a bug. Raising a different exception type counts as a user-visible change, so a fix of that kind still needs its note.

**Does the change alter behaviour?**
Then port it to the other SDKs and link the sibling pull requests, meaning the matching pull requests for those SDKs. A behaviour change is also one of the three things that CLAUDE.md wants called out in the pull request.

**Does it alter what goes over the wire?**
Wire-level changes, those affecting the HTTP traffic itself, are the second item on the call-out list. Tests in this repository look at the same level: they go through the public API, mock HTTP with `respx` or an `httpx2.MockTransport`, and assert on the wire request and headers.

**Will the Python SDK now differ from the other SDKs?**
Cross-SDK divergence is the third item to call out, next to behaviour changes and wire-level changes.

One change can answer yes to several questions. A fix that swaps an exception type is user-visible, and where it changes behaviour it also needs the port, the links and the call-out.